**Does a slow, lengthy Claude response use up the cache's five minutes, or is the timer paused while the model writes?**

The timer keeps running. Because a prompt cache entry's lifetime starts when the request starts, a 4-minute generation leaves about 1 minute for the next request to begin before a 5-minute entry expires. A generation that runs past 5 minutes between reads puts you in the 5-60 minute window, where the 1-hour TTL pays off despite its 2x write price:

```json
"cache_control": {"type": "ephemeral", "ttl": "1h"}
```

On Claude Fable 5.2, Claude Fable 5.1, Claude Mythos 5.2 and Claude Mythos 5.1, a `max_tokens: 0` keep-alive on the 5-minute TTL is usually cheaper in that window.